The error `baa_confirmation_required` is tied to organizations holding a Business Associate Agreement (BAA). The Claude Admin API can return it in two places for Enterprise Frontier Safeguards (EFS, beta): when attaching a customer-owned Amazon S3 bucket to a workspace, and when creating a workspace with such a bucket already attached, where the workspace isn't created. To resolve it, turn on EFS in the Claude Console and select the checkbox about protected health information.